`/create-docker-mcp-tunnel` (mcp-tunnels plugin) creates `config` and `data` subdirectories in the deployment directory, called `$DIR`, and keeps `TUNNEL_DOMAIN` and `TUNNEL_TOKEN` in `$DIR/.env`. Docker Compose loads that file automatically, and it survives reboots, unlike a shell `export`. The command then restricts the file's permissions and keeps it out of Git, along with `data/`, which holds the sensitive `tls.key` and `ca.key`:

```bash
mkdir -p "$DIR"/{config,data}
chmod 600 "$DIR/.env"
printf '.env\ndata/\n' > "$DIR/.gitignore"
```